Several wallets on a prediction market can appear to be a single trader, and a user researching a large bet may want to see that grouping. The Polywhaler plugin for Claude provides these groups as clusters of wallets. Alongside the clusters, it covers three other things a user can ask about under wallets: the trader's record, the positions both open and closed, and the score history.